**Avoiding a second copy of Claude Code skills**

Suppose a team's Claude Code skills live in its repository under `.claude/skills/<skill-name>/SKILL.md`, and the team wants its agents to use them too. Uploading each one to the Skills API, then pinning versions agent by agent, duplicates the effort, and the uploaded copies drift as soon as the repo is edited. Claude Managed Agents (beta `managed-agents-2026-04-01`) avoids this on Anthropic-hosted `anthropic_cloud` environments: a session mounts the GitHub repository and picks up the skills that are versioned next to the code. That capability is repository skill discovery.